`usage.output_tokens` in a Claude API response is the token count billed for that response. Because it covers Claude's full thinking (its reasoning before answering), it won't match the text that is visible. The nested field `usage.output_tokens_details.thinking_tokens` reports how much of that total went to thinking.

```json
{
  "usage": {
    "input_tokens": 64,
    "output_tokens": 505,
    "output_tokens_details": {
      "thinking_tokens": 163
    }
  }
}
```

Here 505 output tokens are billed, and 163 of them were thinking.